Selling BND at a loss while buying AGG is the example of a pairing that goes to the advisor or tax preparer for confirmation, as does any loss sale matched with a fund on the same or a substantially similar index. No such pairing is ever described as safe. Automatic reinvestment of dividends or capital gains within the 30-day window can also create a wash sale, so reported reinvestment is checked on loss positions, and any losses the holdings data shows as already disallowed get a mention. Claude is given these duties by portfolio-rebalance-review in Anthropic's Claude for Financial Advisors plugin.